No certificate, a CA with its key, or a server certificate: whichever of these you provided when deploying a Claude Enterprise MCP tunnel selects the way to change its certificate authority (CA). In that order, the procedures are:

1. "Replace the CA that setup created"
2. "Replace your own CA"
3. "Replace the CA of your server certificate"

If the tunnel went in through `kubectl apply` or Kustomize, the third procedure is always the right one, and you carry it out by following its Helm steps.